One plugin in, or one plugin out: both edits to what Claude loads in Slack begin with a fresh read and end with a complete list. If the read returns plugins A and B, adding C means submitting A, B and C, while dropping A means submitting just B. This is how the update for Claude Tag Bundle plugins works, since the submitted list replaces whatever was stored. A Bundle is what loads plugins into Claude's Slack sessions, and the Claude Tag API that edits it is in beta and open only to Claude Enterprise organizations.